`requests.cpu`, found under `server.resources` in the server values file, sets the CPU for a self-hosted Claude Managed Agents server deployed on Kubernetes. The recommended amount is 4 vCPUs for each server, provided that its dynamic workflow runs often approach 128 workflow agents at once. Dynamic workflows are a beta feature: an agent writes a script that starts many agents, and the server runs that script in the background. The figure of 128 assumes that `scheduler.max_concurrent_turns` has its default value.